**Pairing session: reading a Compliance API permission error**

Tomás shows Mei a failed call from their Claude Compliance API integration. The status is 403 Forbidden and the body is this:

```json
{
  "error": {
    "type": "permission_error",
    "message": "Missing required scopes. Got: ['read:compliance_activities'] Needed one of: ['read:compliance_user_data', 'read:org_audit']"
  }
}
```

**Tomás:** Has our key expired?

**Mei:** An expired key produces a 401 Unauthorized, as does a deactivated or unrecognized one, and you fix that by re-enabling or replacing the key. This is a 403, and the message explains it. `Got:` introduces the scopes your key holds, only `read:compliance_activities` here. `Needed one of:` introduces the scopes that would be accepted.

**Tomás:** So we need both of those?

**Mei:** One is enough, either `read:compliance_user_data` or `read:org_audit`. Create a key that carries it. Retrying with the current key is pointless until that is done.

**Tomás:** Is every 403 about scopes?

**Mei:** No. Sometimes the fix is to use the right key type. And if you were deleting a project or a file, the delete may have been refused by organization settings.

**Tomás:** Suppose the new key fails too and we escalate to support. I saved the JSON.

**Mei:** Save the headers as well. The format is the standard one for Claude API errors: a non-2xx status, a JSON `error` object with `type` and `message`, and a `request-id` response header. The `request-id` value is what you include in the escalation, and the body above does not contain it.